**Can a repo I haven't trusted switch off my hooks through its own settings?**

In the two setups that Claude Code 2.1.323 changed, it can't anymore. The first is a self-hosted runner operating under `--trust-workspace false`. The second is a VS Code session in an untrusted folder. In both, the repository's settings can no longer disable your hooks, and they can no longer turn plugins on or off either. The changelog entry names only those two situations, so read it as a statement about them specifically.